The final answer you see printed is not a raw dump of subagent output. `claude-opus-5-6` is expected to read the reports returned from the fan-out and combine them into one response. Earlier in the same turn, before any subagent is launched through the Workflow tool, it is expected to explore with a handful of bash commands. Scout, dispatch, synthesize: that sequence is the expected behavior for substantive requests when orchestration mode is on in the Python example for the Claude API.